An empty `ANTHROPIC_API_KEY` or `ANTHROPIC_AUTH_TOKEN` counts as unset in the Anthropic C# SDK v13 for the Claude API. In the Java SDK v3, `fromEnv()` applies the same treatment to an empty key or token, whether it sits in an environment variable or in the `anthropic.apiKey` or `anthropic.authToken` system property. Those two properties count as the environment. Java v2's `fromEnv()` used the empty value as the key or token.